A base model ID on Amazon Bedrock is a Claude model's identifier before any inference profile prefix is attached. For dateless models (the Claude 4.6 generation and later) it has this shape:

```text
anthropic.claude-{name}-{major}[-{minor}]
```

Examples are `anthropic.claude-opus-4-7`, `anthropic.claude-opus-5` and `anthropic.claude-sonnet-5`. Claude Opus 4.6 is an exception, since its ID still ends in `-v1`. The `bedrock-runtime` endpoint takes the base ID together with a prefix such as `global.` or `us.`.